**Self-test: predict how Claude Opus models treat C# thinking settings**

Each question describes a request sent with the Anthropic C# SDK. `Thinking` is the property of `MessageCreateParams` that configures Claude's reasoning before it answers, and `OutputConfig.Effort` is the effort level.

**1. A request to Claude Opus 4.8 has no `Thinking` value. The same request then goes to Claude Opus 5. Do they behave alike?**
They differ. On Opus 4.8, as on Opus 4.7, omission meant no thinking. Claude Opus 5 has thinking on by default and runs it adaptively.

**2. Does adding `ThinkingConfigAdaptive` to a Claude Opus 5.6 request switch thinking on?**
It was already on. Opus 5.6, Opus 5.5 and Sonnet 5.6 always think, and for them, as for Opus 5, sending `ThinkingConfigAdaptive` is equivalent to leaving `Thinking` out.

**3. Claude Opus 5 receives `ThinkingConfigDisabled` at effort `max`. What comes back?**
A 400 error comes back, and `xhigh` fails the same way. Opus 5 allows disabled thinking only at `high` or lower.

**4. Would effort `medium` make `ThinkingConfigDisabled` valid on Claude Opus 5.5?**
It would not. Opus 5.5, Opus 5.6 and Sonnet 5.6 answer with a 400 whatever the effort.

**5. No effort is set. Which level applies?**
Claude Opus 5 uses `high`, while Opus 5.5, Opus 5.6 and Sonnet 5.6 use `medium`.

**6. Which mode is recommended for Claude 4.6+ models?**
Adaptive thinking, in which Claude judges dynamically when to think and how much. Use it, rather than a token budget, on Fable / Mythos 5/5.1/5.2, Opus 4.6+ and Sonnet 4.6+.